FORMS.md, in the PDF skill of the research-agent demo in the anthropics/claude-agent-sdk-demos repository, gives Claude a correction loop for non-fillable forms. The loop begins if any rectangles look wrong in the validation images, which show entry areas in red and labels in blue. Claude is told to fix `fields.json`, the file that defines the bounding boxes, then regenerate the validation images and verify them again. This process is to be repeated until the bounding boxes are fully accurate.